**How can a teammate tell quickly what the tuning loop is allowed to alter?**

*My colleague owns half the repo and wants to see the boundaries before we hill-climb our Claude app's eval score.*

Show them the scope table from the plan. In `/claude-api hillclimb`, which repeatedly changes your app and reruns a fixed eval, scope is written as two columns headed "will change" and "won't touch." The rows come from what you already agreed was in scope. An illustrative one:

| will change | won't touch |
|---|---|
| system prompt | grader script |
| tool descriptions | eval cases |
| `effort` | model choice |

The table is meant to be read at a glance, so your colleague sees exactly which files and knobs are in play. It is part of the plan you approve before any file is edited.